**Which command-line tools work with environment variables in Claude Managed Agents vaults? And can any of them let my agent use the web?**

Most CLIs that send their key in an HTTP request work with vault environment variables, where the sandbox holds a placeholder and the real key is attached at the network boundary. Anthropic names the Browserbase, KERNEL, Notion, Ramp and Sentry CLIs as examples. The claim covers most such CLIs, not all of them.

For the web, look at Browserbase and KERNEL. According to Anthropic's announcement, those two CLIs gave Managed Agents browser capabilities for the first time, so agents can navigate and interact with the web alongside their other tools.